A gym owner reading through a draft offer for a front-desk hire stops at a paragraph about ending the job without notice and asks whether it has to stay. The paragraph comes from the offer letter template in the job-post-builder skill of Anthropic's Small Business plugin, under the heading Employment At-Will.

It defines at-will employment as "meaning either you or the company may terminate the employment relationship at any time, with or without cause or advance notice." The clause is not mandatory: an instruction above it says to include or delete it depending on jurisdiction and employment type. The template also identifies at-will employment as a US term, which outside the US is a placeholder for the equivalent local terms. Because at-will provisions vary by jurisdiction, the template says they should be reviewed by qualified legal counsel, so the owner raises the question during that review.